A procurement lead has to summarize, for a steering committee, what a security vendor says its customers actually gained. For Vega, whose cyber defense platform uses Claude as a reasoning engine, the figures come from its Claude customer case study and cover production deployments. Customers reclaimed roughly 67% of analyst time, or about two-thirds. They completed investigations up to 44 times faster. They paid up to 82% less for data than with ingestion into a legacy SIEM, a security information and event management platform.

The last two numbers are stated as "up to" figures, so the summary should present them as upper bounds. The case study also gives one customer-specific result: a Fortune 500 insurer cut mean time to triage from 25 minutes to under 3.